When the Model Context Protocol (MCP) project defined how to replace a departing Lead Maintainer and how to amend its governance, the structures already in place were left unmodified. The succession and amendment procedures were additions that covered scenarios with no explicit process before. For that reason, no backward compatibility concerns were identified. The proposal that introduced them is SEP-2085, "Governance Succession and Amendment Procedures," created 2025-12-05, whose Final status marks it as a record of what was accepted.